**`/zra/team/{teamId}/team_members` (Zoom Revenue Accelerator API)**

`/zra/team/{teamId}/team_members` is the Zoom Revenue Accelerator API path for the members of the team identified by `{teamId}`. Three methods are defined on it. GET, with operation ID `ListTeamMembers`, lists the members. POST, with `AssignTeamMembers`, assigns them. DELETE, with `UnassignTeamMembers`, unassigns them. These operations are recorded under the Teams tag in the Revenue Accelerator reference of the partner-built Zoom plugin in anthropics/knowledge-work-plugins.